Two maintainers of an open-source note-taking app disagree while writing the credits page for their dependencies. One remembers the `anthropic` package as MIT-licensed from an older version he used, while the other is sure that it is Apache-licensed.

Each of them has part of the picture. The `anthropic` package is the Anthropic SDK for Python, which provides access to the Claude API from Python applications, and it is licensed under the Apache License, Version 2.0, with details in the `LICENSE` file of the anthropics/anthropic-sdk-python repository. The project changed to that license from the MIT License, and two things remain under MIT: versions released before the change, and third-party contributions merged before it. The `LICENSE-MIT` file covers those. For their credits page, the maintainers should check whether the version they use was released before or after the change.